# Choosing between the MCP connector and a wrapped MCP server in Claude Managed Agents

Claude Managed Agents (beta on the Claude API and Claude Platform on AWS, beta header `managed-agents-2026-04-01`) can give an agent the tools of an MCP server in two ways. The deciding question is who can reach the server over the network.

**Use the MCP connector when Anthropic can reach the server.** The connector opens its connection from Anthropic's side. The server therefore has to offer an HTTP endpoint that Anthropic can get to, either directly or by way of an MCP tunnel.

**Wrap the server as custom tools when only your network can reach it.** Custom tools are tools that your own code runs. In a self-hosted sandbox, that code can be your worker. The worker takes the role of MCP client, and you declare each of the server's tools on the agent as a custom tool. Nothing outside your network has to connect in to the MCP server, and you don't run a tunnel.

| Question | MCP connector | Wrapped as custom tools |
| --- | --- | --- |
| Who connects to the server? | Anthropic | Your worker |
| What must the server expose? | An HTTP endpoint Anthropic can reach, directly or through a tunnel | No inbound connectivity from outside your network |

With wrapping, three kinds of data still go to Anthropic: the tool definitions you declare on the agent, the input of every call, and the result your worker posts.

Check your language before you commit to wrapping. The prebuilt worker for this job is `EnvironmentWorker`, and it exists only in the Python, TypeScript, and Go SDKs. It should connect to the MCP server once when it starts and hold a single MCP session for as long as it runs. The `ant` CLI worker can't register a custom tool implementation.